A payroll software team type-checks its Ruby codebase with Sorbet. They are adding a Claude-powered help assistant and want its message objects checked like the rest of their code, since the loose hashes in their prototype carry no such safety.

The Anthropic Ruby SDK ships comprehensive RBI definitions, the type definition files that Sorbet reads, and it has no dependency on `sorbet-runtime`. To get typesafe request parameters, build them from the SDK's classes, such as `Anthropic::MessageParam`:

```ruby
anthropic = Anthropic::Client.new
anthropic.messages.create(
  max_tokens: 1024,
  messages: [Anthropic::MessageParam.new(role: "user", content: "Hello, Claude")],
  model: Anthropic::Model::CLAUDE_OPUS_5_6
)
```

The prototype's form, `messages: [{role: "user", content: "Hello, Claude"}]`, produces an equivalent request. Plain hashes work with the SDK, but they are not typesafe, so the team swaps them for the class form.